When Claude's file tools can't open a file in a Code session of Claude Desktop on third-party (3P), or a user can't attach a folder in the Claude tab, the location may lie outside the roots that the administrator allowed. File tools in Code sessions can still open plugin files beyond those roots, and in a local session they can open Claude Code's own plan files as well. This limit concerns file tools, not shell commands. The roots come from the `allowedWorkspaceFolders` setting.